**Q: One of our people set up a Cowork scheduled task that runs in the cloud. In the Claude Compliance API, do those runs show up under him or under some agent? And is there one session per run?**

They show up under him. Each cloud run of a Cowork scheduled task takes place in a remote session with the same owner as the task. A task that a user creates in Cowork yields user-owned sessions, so a `user_ids[]` filter naming him on `GET /v1/compliance/apps/sessions/remote` (Claude Enterprise organizations only) matches them.

Don't count on one session per run. A run can start a new session or continue an existing one. When it continues one, `created_at` is when that session began, not when the run took place.